A developer at a game studio maintains a wrapper library for his team's Claude administration tasks. His function for removing a storage entry handles the "still in use" and "listed in a policy" failures, and a teammate asks whether any other failures can occur.

Two more specific codes exist. Besides `external_storage_in_use` and `external_storage_in_workspace_policy`, both HTTP 400, the beta Claude API endpoint Delete External Storage (`DELETE /v1/organizations/external_storage/{external_storage_id}`) can return `invalid_storage_arn` with HTTP status 400 and `sandbox_egress_restricted` with HTTP status 403. Each arrives as the value of `error.details.error_code` in the response body. He should add a branch for both, noting that `sandbox_egress_restricted` is the only one of the four that comes with a 403, so code that inspects only 400 responses would miss it. The API's general HTTP errors remain possible too.